# Runbook: the test agent exited, so which exit did it take?

This runbook covers a Python agent built on Anthropic's async tool loop tutorial for the Claude Messages API. Async tools let a slow tool such as `run_tests` reply with a running result and deliver its final, late result afterward. They need a model that supports them; the tutorial uses `claude-opus-5-6`.

The function `run_loop` returns without an exception in three cases.

**The output ends with `Claude stopped early: max_tokens`.** The `stop_reason` was something other than `tool_use` or `end_turn`. The loop discarded that response, so you won't find it in `messages`.

**The process quit right after Claude's last text.** Claude ended its turn, and nothing was running.

**The process sat silent for 30 minutes and then quit.** Claude ended its turn with work in progress, and no call finished in time.

The second and third exits share one branch, which handles responses without `tool_use` blocks:

```python
if not calls:
    add_response(response.content)
    late_results = take_finished(MAX_IDLE_SECONDS)
    if not late_results:
        return
    add_results(late_results)
    continue
```

`take_finished` waits for a running call and collects final results. An empty list ends the loop, while any result is stored and triggers another request. The 30 minutes come from `MAX_IDLE_SECONDS = 1800`. Don't confuse it with `MAX_WAIT_SECONDS = 600`, which bounds the hold of a `wait` tool call and is also sent as that tool's `max_wait_seconds`.

**Inspecting the history afterward.** Cleanup ends each running call with a `failed` result. If the loop stopped before storing a response, after an early stop or an error such as a failed request, look for those results inside the last `user` message of tool results. They were merged into it, because no response from Claude follows it.